**Where to practice prompt engineering on a concrete task**

Given an athlete's height, weight, physical goals and dietary restrictions, a prompt can be asked to produce a meal plan covering a single day. Building and improving that prompt is how prompt engineering is taught in "Claude with Amazon Bedrock", a Claude Academy course. To test each version of the prompt, learners use the course's improved evaluation pipeline, which lives in the notebook named `001_prompting.ipynb`.